A call to the Messages API at `/v1/messages` that includes the `thinking` field qualifies for zero data retention and for HIPAA readiness. Each qualification carries a limit. Covered Models are subject to restrictions under zero data retention, and HIPAA eligibility does not extend to thinking titles, the short status line an application can display during reasoning. The feature these terms describe is thinking, Claude's way of working through a problem before it writes the answer.